A root cause that is stated confidently and turns out wrong closes the investigation, and then the fix fails. The root-cause-capa skill in Claude for Manufacturing regards that outcome as worse than handing over a ranked list. It therefore never issues one unqualified verdict, and instead returns several candidate causal chains that show the evidence contradicting them alongside the evidence supporting them. This is the second of its two governing rules, worded "Rank, do not conclude."